**Q: We're building a tool that creates sub accounts in Zoom and occasionally cuts one loose. Which classic scope covers that, and what else comes with it?**

That is `account:master`, described as "View and manage sub accounts". According to the classic OAuth scopes reference in the Zoom plugin from Anthropic's knowledge-work-plugins repository, it is associated with "Create a sub account", "List sub accounts", "Get sub account details" and "Disassociate a sub account".

The same scope carries eight more APIs: "Update the account owner", "Update options", "Get plan usage", "List upcoming renewal accounts", "Get account's managed domains", "Get account's trusted domains", "Upload virtual background files" and "Delete virtual background files". That makes 12 associated APIs in total.